The billing module in Farah's open-source shop software needs sign-off from someone who didn't write the change. An outside contributor has sent a tax-rounding fix from a fork, and Farah is unsure who on her team is allowed to give that independent approval.

Her repository uses Claude Approvals, and the rule in `.claude/approvals.yml` that covers the module includes `"!pr/authors"`, so it has a seat (an approval the rule asks for) that excludes authors. On a pull request from a fork or an outside contributor, a maintainer who isn't a known author can approve to fill that seat. A maintainer is someone with write access to the repository.

Farah picks a colleague with write access who had no hand in the fix and asks him to approve. If the check's title reads **Cannot tell who wrote this change**, they follow the steps in the check's summary.